The `Claude Tag Admin` permission, granted through a custom role on the Enterprise plan, makes a member a Claude Tag admin. Claude Tag is Claude working in Slack channels. Such an admin can change the per-scope enable switches, which turn Claude Tag on or off for one workspace or channel and are an Enterprise-plan capability, and can also change `Enable Claude Tag in Slack`. Where protected health information (PHI) may be present, give this permission only to people trusted to approve a channel as PHI-free.